The AirOps AI Marketing Platform is available to buy through the Claude Marketplace. An organization that has an existing Anthropic commitment can apply that commitment to the platform. The listing invites buyers to contact the team to find the right path for their organization. AirOps' product is labeled an "AI Search Platform" powered by Claude.